Integration tests for a travel agency's admin tooling leave throwaway teams behind in its Claude Enterprise organization, and the list grows with every run. A teardown step can clear each one.

The Admin API deletes a group with `DELETE /v1/organizations/rbac_groups/{rbac_group_id}`, using an Enterprise Admin API key that has the `write:rbac_groups` scope. The Python SDK equivalent:

```python
import anthropic

client = anthropic.Anthropic()

deleted_group = client.beta.organization.rbac_groups.delete(
    "rbac_group_01UvWxYzAbCdEfGhIjKlMn"
)
print(deleted_group.id)
```

The response confirms what was removed:

```json
{
  "id": "rbac_group_01UvWxYzAbCdEfGhIjKlMn",
  "type": "rbac_group_deleted"
}
```

The teardown should target only the IDs its tests created. A group provisioned by the identity provider (`source_type: "scim"`) cannot be deleted this way, and the request returns 400. Anyone in a deleted group stays in their organization but loses the permissions of the group's attached roles, and any group spend limit stops applying to them. Groups are a Claude Enterprise feature, absent from Claude Console organizations.